A team that works in Slack and wants to pass tasks to Claude inside that workspace can do so by tagging Claude there. Tagging is how a team member hands Claude a piece of work. The Anthropic product that places Claude in a team's Slack workspace for this purpose is called Claude Tag, and it is aimed at work the team shares.